One call to an MCP tool runs immediately, and the next call to that very tool stops to wait for you. In the Claude Managed Agents beta this is expected when the server evaluates each call in advance, looking at the tool, its input, what the agent did earlier, and your intent, meaning your requests. The first call was determined safe and treated like `always_allow`; the second got no determination and was treated like `always_ask`. The permission policy that works this way is `auto`.